`"thinking": {"type": "disabled"}` and `"thinking": {"type": "between_tools"}` are the complete, valid forms for turning thinking off in a Claude API request. Each holds a single key. Claude Opus 5 and Claude Haiku 5.5 take the first form, at `high` effort or lower:

```json
{"thinking": {"type": "disabled"}}
```

Claude Sonnet 5.5 takes the second form instead, also at `high` effort or lower, and it is the only model that accepts it:

```json
{"thinking": {"type": "between_tools"}}
```

Adding `display`, `budget_tokens` or `block_binding` to either one produces a 400 `invalid_request_error`.